**Delete Service Account Workspace Member and archived workspaces**

Delete Service Account Workspace Member is the Claude API endpoint for removing a service account from a workspace, and it returns HTTP 400 when the workspace given in `workspace_id` is archived. This differs from the case of a membership that was already removed, where the idempotent call returns 200. Code that loops over many workspaces can expect the 400 on any archived one.